A freelance developer, Ifeoma, is wiring a back-office assistant into a client's outdoor-gear shop and wants the smallest setup that works. She asks which pieces she must supply and which can wait.

With `merchant_agent_runtime`, from Anthropic's `commerce-agents` repository, she constructs a `MerchantAgent` from a `backend` (the deployment's own `MerchantBackend`), a `skills_dir` and a `config`. Two arguments are optional: `memory_store`, a `commerce_common.memory.MemoryStore`, and `client`, which `docs/deployment.md` covers.

```python
from pathlib import Path

from merchant_agent import MerchantAgentConfig
from merchant_agent_runtime import MerchantAgent

agent = MerchantAgent(
    backend=your_backend,                       # your MerchantBackend
    skills_dir=Path("merchant-agent/skills"),
    config=MerchantAgentConfig(brand_name="Your Store"),
    memory_store=your_store,                    # optional; a commerce_common.memory.MemoryStore
    client=your_client,                         # optional; see docs/deployment.md
)
```

Ifeoma replaces `"Your Store"` with the client's brand name and can drop the last two lines for her first version.